A wedding photographer keeps her whole business inside the apps that came with her Mac. Shot lists sit in Apple Notes, deadlines in Reminders, bookings in Calendar, and conversations with couples are split between Messages and Mail. She wants all of that within reach while she talks to Claude.

Outliner, a plugin listed in the Claude marketplace, covers this case. It brings six Apple apps into Claude: Notes, Reminders, Calendar, Contacts, Messages and Mail. Every app the photographer relies on is on that list, and so is Contacts.

The plugin does not stand alone. It works through Outliner Pro on the user's Mac, so her route to those apps in Claude runs through Outliner Pro on her own machine. The listing is at https://claude.com/marketplace/plugins/outliner.